**Before and after Claude at Bristol Myers Squibb**

Anthropic's case study of Bristol Myers Squibb (BMS), "Speeding up new medicine discovery," reports changes in several kinds of work at the pharmaceutical company. Each comparison below reflects the case study's own account.

| Work | Earlier arrangement | With Claude |
|---|---|---|
| Answering a real-world data question | Up to two months | Five minutes or less |
| Researchers' access to company data | Dashboards built by internal teams | Direct querying and analysis |
| Operations queries to HR software and IT service management systems | Reliance on engineering teams | Plain-language queries, which teams were beginning to use |
| Developer and data scientist work | Building and maintaining their own orchestration and agent infrastructure | Focus on building new products, with Claude Code |

The first row concerns real-world evidence questions, for which Claude worked across the 30 to 40 external medical records and claims databases that BMS subscribes to. Two months was the upper end of the earlier time, not a figure for every question.

The second row reflects the goal that BMS set across the company, which was to make decades of siloed data instantly accessible and actionable no matter where it lives or which function owns it.

The third row describes an early stage. Operations teams were only beginning to ask questions of HR and IT systems in plain language when the case study was written.

The last row applies to the global developers and data scientists who were first to receive Claude Code, a group that the case study counted at more than 3,000.